**Troubleshooting Guide: Zoom Video SDK for Windows**

These entries follow the video-sdk/windows skill of the partner-built Zoom plugin, found in Anthropic's knowledge-work-plugins GitHub repository and written against Zoom Video SDK for Windows v2.x.

**Callbacks never fire.** Check whether the app runs a Windows message loop. The SDK depends on the Windows message pump to deliver callbacks; when no loop exists, they sit in a queue and are never invoked. The skill treats the loop as mandatory and attributes 99% of "callbacks not firing" issues to its absence. Details are in troubleshooting/windows-message-loop.md.

**Video subscription returns error 2.** Subscribe in `onUserVideoStatusChanged`. The skill warns against subscribing in `onUserJoin`, because a user's video may not be ready when the user first joins, and advises waiting for the video status change callback. The relevant document is examples/video-rendering.md.

**You cannot find the controller for a feature.** Open concepts/singleton-hierarchy.md, the Singleton Hierarchy document. It is a 5-level deep navigation map showing how to reach every feature of the SDK.

**You do not know how to implement a feature.** Go to concepts/sdk-architecture-pattern.md. The skill describes this SDK Architecture Pattern document as the key to the entire SDK and tells developers to read it first.

**You need a quick checklist.** RUNBOOK.md offers a 5-minute checklist for preflight and debugging.

**You have an unfamiliar error code.** The tables in troubleshooting/common-issues.md explain what the codes mean.